**Finding a developer's identity provider or cloud sign-in in Claude Code**

When an organization manages Claude Code from the Enterprise Admin Console, `/status` in a `claude` session reports the developer's sign-in to the gateway or cloud provider. Where Claude Code handles the sign-in to the cloud provider, a working state reads `signed in`, found under **Google Cloud sign-in** or **Microsoft Foundry sign-in**. Where developers authenticate through the organization's identity provider, the output lists the name they signed in with and the identity provider's host, in the row called **Gateway sign-in**.